**`BetaBrowserClickTarget`**

`BetaBrowserClickTarget` is a union type used by the browser toolset in the Claude platform's beta Messages API. It says where to act, and it takes one of two forms:

```
BetaBrowserClickTarget = BetaBrowserCoordinateTarget or BetaBrowserRefTarget
```

`BetaBrowserCoordinateTarget` gives a viewport coordinate and has `type: "coordinate"`. `BetaBrowserRefTarget` gives an element reference and has `type: "ref"`.